The engineer who set up Claude's early connection to a brewery's batch logs has moved to another team, and the replacement isn't scheduled until after harvest season. The new maintainer wants to know what could break if the setup is left alone.

The tunnel's page shows "This is a beta tunnel", the banner for a research preview MCP tunnel in Claude Enterprise that has to be replaced. Until that happens, the item on a clock is the server certificate, which expires after 90 days. The maintainer should check that certificate renewal actually runs, on Helm or on Docker Compose, whichever the install uses.

A leak is the other case to prepare for. If the tunnel's token or key leaks, follow the response procedure for a research preview tunnel. The old install's chart must never be changed.